Halima's nightly script has an agent reconcile warehouse counts. Her first version quit at the first pause, halfway through the job. Her second version had no exit condition at all.

A loop that drives a Claude Managed Agents session has two exits. It stops on a `session.status_idle` event whose `stop_reason.type` is anything other than `requires_action`, such as `end_turn` or `retries_exhausted`. It also stops on `session.status_terminated`. An idle with `requires_action` isn't an ending, because the session is waiting for custom-tool results. The Claude Cookbook's `run_gate_loop` also skips idle events that carry no `stop_reason`. In Python, over the session's event stream:

```python
for ev in stream:
    if ev.type == "session.status_idle":
        stop = getattr(ev, "stop_reason", None)
        if stop is None:
            continue
        if stop.type != "requires_action":
            break  # end_turn / retries_exhausted
        # answer the waiting custom-tool calls here
    elif ev.type == "session.status_terminated":
        break
```